# Design Note: Running Claude Code on Bedrock or Vertex

**Goal.** Give engineers a uniform Claude Code setup that calls models through the organization's Bedrock or Vertex account and keeps Opus unavailable.

**Credentials.** Neither platform requires exposing a secret key or access key to use Claude Code. On Bedrock there are two routes. The first configures the AWS CLI, then adds the necessary Claude Code configs and starts Claude Code:

```
aws configure
```

The second uses Bedrock API keys, a new AWS feature that provides keys for Bedrock usage without full AWS credentials.

**Traffic.** With Claude Code configured for Bedrock or Vertex and `CLAUDE_CODE_DISABLE_NONESSENTIAL_TRAFFIC` set, Anthropic receives only essential telemetry. Every model API request travels directly to the organization's own Bedrock or Vertex endpoints.

**Distribution.** Custom environment variables, including the one above, go into a wrapper script that sets them before running Claude Code. Permissions live in `.claude/settings.json` files as allow and deny lists. Because `*` wildcards do not always match as expected, the lists get thorough testing before rollout.

**Blocking Opus.** The Opus rate limit is set to 0 in the Bedrock or Vertex project settings. We rejected the alternative of simply disabling the model, since users may still be able to switch models in Claude Code even when Opus is disabled in Vertex. Rate limiting is the most effective approach. An organization on the Claude Console would apply the restriction through rate limiting in its Console organization instead.